A technical writer uses Claude Code to research libraries and likes to keep a record of its web lookups. He set up his own hooks for helper agents starting and stopping. They fire for `Explore`, but stay silent when the built-in agent that fetches web pages runs.

This is an exception in Claude Code. For the built-in `web-fetch` subagent, `SubagentStart` and `SubagentStop` hooks run only when they come from managed settings. His hooks are set elsewhere, so they don't run for it. The replacement is to match the `WebFetch` tool: a `PreToolUse` hook takes the place of `SubagentStart`, and a `PostToolUse` hook takes the place of `SubagentStop`.

```json
{
  "hooks": {
    "PreToolUse": [
      {
        "matcher": "WebFetch",
        "hooks": [
          {
            "type": "command",
            "command": "/path/to/before-fetch.sh"
          }
        ]
      }
    ],
    "PostToolUse": [
      {
        "matcher": "WebFetch",
        "hooks": [
          {
            "type": "command",
            "command": "/path/to/after-fetch.sh"
          }
        ]
      }
    ]
  }
}
```